Turning free-text bug reports into validated, typed objects is a fit for JSON outputs in the Claude TypeScript SDK. Describe the fields with Zod, and call `client.messages.parse()`, which checks Claude's reply and returns it as `parsed_output`, typed like your schema. The Zod schema goes into `output_config.format` only after being wrapped by the helper that transforms it, `zodOutputFormat()` from `@anthropic-ai/sdk/helpers/zod`.

```typescript
import { z } from "zod";
import { zodOutputFormat } from "@anthropic-ai/sdk/helpers/zod";

const BugSchema = z.object({
  title: z.string(),
  reproducible: z.boolean()
});

const client = new Anthropic();
const response = await client.messages.parse({
  model: "claude-opus-5-6",
  max_tokens: 1024,
  messages: [{ role: "user", content: "The export button crashes every time." }],
  output_config: { format: zodOutputFormat(BugSchema) }
});
console.log(response.parsed_output);
```